**Shard 1's results vanished from the conversation after I swapped in shard 2's. What did I do wrong?**

*Async tools on the Claude Messages API. I'd sent shard 1's output as a progress update, left Claude's response out of `messages`, then replaced the block.*

You overwrote a block that needed merging. A progress update is a later result for a call that's still running. When it sits in the last `user` message after a left-out response, replace it with one block that has the output of both results and the `status` of the new one, whether running or final. Otherwise, the update's output is lost:

```json
{
  "type": "tool_result",
  "tool_use_id": "toolu_01",
  "status": "running",
  "content": "Shard 1: 80 passed. Shard 2: 75 passed, 1 failed."
}
```